Retirements in the Sonnet line began on Jul 21, 2025 with `claude-3-sonnet-20240229` (Claude Sonnet 3). Oct 28, 2025 took both Claude Sonnet 3.5 IDs, `claude-3-5-sonnet-20240620` and `claude-3-5-sonnet-20241022`. In 2026, Feb 19 removed `claude-3-7-sonnet-20250219` (Sonnet 3.7), Jun 15 removed `claude-sonnet-4-20250514` (Sonnet 4), and Nov 30 removed `claude-sonnet-4-5-20250929` (Sonnet 4.5). These dates hold for the Claude API, Claude Platform on AWS, Microsoft Foundry and Anthropic-managed Google Cloud. Google-managed Google Cloud and Amazon Bedrock schedule independently, and Sonnet 4.5 remains on `bedrock-runtime`.